**`"thinking": {"type": "disabled"}` on Claude Opus 5**

`"thinking": {"type": "disabled"}` turns off thinking, which Claude Opus 5 otherwise runs by default. The Claude Messages API accepts the setting on Claude Opus 5 only when the effort level, set in `output_config.effort`, is `high` or lower. Combining it with `xhigh` or `max` returns a 400. This pairing is valid on Claude Opus 5:

```json
"thinking": {"type": "disabled"},
"output_config": {"effort": "high"}
```